**Q: Overnight research session on Claude Managed Agents. I want it to stop around five dollars. Which knob?**

Use a session budget: a hard, platform-enforced, dollar-denominated cap on one session. Set it at creation, because adding one later returns a 400. With the Python SDK's `client.beta` namespace:

```python
session = client.beta.sessions.create(
    agent=AGENT_ID,
    environment_id=ENVIRONMENT_ID,
    budget={
        "type": "limit",
        "max_list_cost": {"amount": "500", "currency": "USD"},
    },
)
```

The amount is an integer string in cents, so "500" is $5, and decimals such as "5.00" are rejected. Cost is measured at public list rates. At the cap, the session goes `idle` with `stop_reason: budget_reached`. The total can overshoot by one model request per running thread, or further with async tools. Models without a list price can't be budgeted.

The Messages API's `task_budget` is a different feature: an advisory token budget that the model uses to pace itself.